One helper named `rotateSecret()` was supposed to handle everything in a beekeeping supplier's shop backend, where an agent edits the store's code and reports in Slack. The helper needs two branches, because Claude Managed Agents (beta) rotates the two secrets through different PHP endpoints. The Slack login is an MCP OAuth credential in a vault (a credential store for tool servers). The GitHub token belongs to the repository mounted on the session.

```php
// Vault credential
$client->beta->vaults->credentials->update(
    $credential->id,
    vaultID: $vault->id,
    auth: [
        'type' => 'mcp_oauth',
        'access_token' => 'xoxp-new-...',
        'expires_at' => '2026-05-15T00:00:00Z',
        'refresh' => ['refresh_token' => 'xoxe-1-new-...'],
    ],
);

// Mounted repository
$client->beta->sessions->resources->update(
    $repoResourceId,
    sessionID: $session->id,
    authorizationToken: 'ghp_your_new_github_token',
);
```

Watch the spelling in the second branch. The update argument is camelCase `authorizationToken`, while the key in the `resources` entry at session creation is snake_case `authorization_token`.